**When a remediation ticket closes in our tracker, I'd like a webhook handler to mark the matching Security posture control as done. Which Compliance API call writes that?**

None does. Marking a control as done means making an attestation, a person's recorded statement of how the organization stands on a control, and the Compliance API has read access to attestations only. It cannot make them.

Attestations are created in one place: the Security posture page in claude.ai Organization settings, headed Security Center, by someone who can attest. Your handler could notify that person when the ticket closes, and they would then save Completed (`completed`) on the page. Your tooling can observe what happened afterward, since the Compliance API Activity Feed records an activity when someone attests to a control.